**Q: Am I right that a behavior change in the `ant` CLI needs a test that would have failed without it?**

That's correct. Under REVIEW.md in anthropics/anthropic-cli, a behavior change with no test that fails before it and passes after is reported as Important, alongside functional bugs. Two neighboring rules concern duplication. One flags a fix made to a single copy of logic that exists more than once. The other flags a hand-written list of fields, variants or names that generated code also carries, when a missed member would cause a bug and the list has no tripwire test.